# Code Review: A Python Settings Module for Claude Sonnet 4.6

This module holds an application's own constants for calling Claude Sonnet 4.6.

```python
MODEL_IDS = {
    "claude_api": "claude-sonnet-4-6",
    "microsoft_foundry": "claude-sonnet-4-6",
    "claude_platform_on_aws": "claude-sonnet-4-6",
    "amazon_bedrock": "claude-sonnet-4-6",
}
MAX_OUTPUT_SYNC = 300_000
THINKING_MODE = "extended"
ASSUMED_DEFAULT_EFFORT = "medium"
```

**`MODEL_IDS`.** The first three entries are correct, and the same ID would also serve Claude Models on Google Cloud, whether Google managed or Anthropic managed. The Amazon Bedrock entry is wrong. Bedrock hosts Claude Sonnet 4.6 on the `bedrock-runtime` endpoint (InvokeModel and Converse APIs) under `global.anthropic.claude-sonnet-4-6`.

**`MAX_OUTPUT_SYNC`.** The synchronous Messages API caps Claude Sonnet 4.6 at 128K output tokens. The 300K figure is a beta limit of the Message Batches API and needs the `output-300k-2026-03-24` header. That header also covers Claude Opus 5.5, Opus 5, Opus 4.8, Opus 4.7, Opus 4.6, Sonnet 5.5, Sonnet 5 and Haiku 5.5.

**`THINKING_MODE`.** Extended thinking, the manual mode set with `budget_tokens`, is deprecated on Claude Sonnet 4.6. Adaptive thinking is the mode to use: the model chooses how much to think, guided by the effort parameter.

**`ASSUMED_DEFAULT_EFFORT`.** On the Claude API, Claude Sonnet 4.6 defaults to `high`, as does Claude Fable 5.2. The `medium` default belongs to Claude Sonnet 5.6, Opus 5.6 and Haiku 5.5.

The revised constants:

```python
MODEL_IDS["amazon_bedrock"] = "global.anthropic.claude-sonnet-4-6"
MAX_OUTPUT_SYNC = 128_000
MAX_OUTPUT_BATCH_BETA = 300_000
BATCH_BETA_HEADER = "output-300k-2026-03-24"
THINKING_MODE = "adaptive"
ASSUMED_DEFAULT_EFFORT = "high"
```